To learn whether a plugin marketplace would synchronize into claude.ai without connecting it or having it stored, an organization can run a check through the Claude API. Which call to use depends on where the marketplace is. If it lives in a public GitHub repository, the call is `POST /v1/organizations/plugin_marketplaces/validate_repository`. If it is sent as a `.zip` of the marketplace directory, the call is `POST /v1/organizations/plugin_marketplaces/validate_archive`. Both belong to the beta Organization endpoints.